A batch pipeline that generates very long results on Claude Sonnet 5.5 should check one thing before switching to Claude Sonnet 5.6: the newer model is not listed as supporting output of up to 300k tokens. That extended limit is a beta capability of the Message Batches API, enabled by the header `output-300k-2026-03-24`. Besides Claude Sonnet 5.5, it covers Claude Sonnet 5, Claude Sonnet 4.6, Claude Haiku 5.5, Claude Opus 5.5, Claude Opus 5, Claude Opus 4.8, Claude Opus 4.7, and Claude Opus 4.6.